In the Python SDK, `client.beta.organization.spend_limits.set` targets one Claude Enterprise member through its `scope` dictionary, which holds `"type": "user"` and the member's `user_id`. The cap goes in `amount` as a string counted in minor units, such as cents, next to a `period`. The returned spend limit exposes `id` and `amount`. This Spend Limits API write requires an Enterprise Admin API key with `write:spend_limits`.

```python
client = anthropic.Anthropic()

spend_limit = client.beta.organization.spend_limits.set(
    scope={"type": "user", "user_id": "user_01AbCdEfGh"},
    amount="500000",
    period="monthly",
)

print(f"id: {spend_limit.id}")
print(f"amount: {spend_limit.amount}")
```